**Q: I ran `/ultrareview` in a non-interactive Claude Code session and it refused. Other times it tells me there's nothing to review. What are the rules?**

Claude Code 2.1.277 (September 18, 2026) changed both behaviors. In non-interactive sessions, `/ultrareview` began refusing when the repository has no base branch or shared history, so check for those first.

The release also improved the case where there is nothing to review. The messages now say which case you're in and offer a command that reviews your latest commit. A brand-new repository gets its own handling: its first commit is reviewed in full.